**Remembering work already done on a message**

Oksana maintains a museum's audio-guide app, which sends the same long exhibition catalog to Claude with each visitor question. She wishes Claude could notice a message it has just handled and skip the groundwork.

Prompt caching on the Claude API does this. On the initial request, Claude performs all the usual preprocessing: it tokenizes the prompt into smaller pieces, creates embeddings for each token and adds context from surrounding text. It then stores the results in a cache instead of throwing them away.

The cache acts like a lookup table that pairs a message with the work already done on it. When the catalog message appears again, Claude reuses that stored work. Entries are temporary: by default they live for 5 minutes, with each reuse refreshing the timer at no extra cost.